**Short answers, yet a wait before they start**

Tomás maintains a tool for a property firm that asks Claude on Amazon Bedrock a series of yes-or-no questions about a long lease. He assumed that one-word answers meant Claude had almost nothing to do, so he kept shortening the requested output.

His effort missed a large piece of the work. Before Claude generates any response, it does preprocessing on the input message: it tokenizes the prompt, creates embeddings (representations) for each token, and adds context based on surrounding text. Those three steps concern the input only, and generating output text comes after them as the fourth step.

Prompt caching targets that preprocessing. The first question writes the work on the lease to a cache, and later questions that include the same lease can read it. The cache lives for 5 minutes, so Tomás should send the questions close together.